No upfront error warns that a schema will block a retry on another model. The Claude API accepts the request, the requested model works with the schema, and a later refusal is simply returned because the schema can't be enforced on the fallback model. It may use a keyword outside JSON Schema, or go over that model's schema limits, which are tighter for Claude 5.5 and earlier models. Streaming makes no difference. This case of server-side fallback (beta) arises when either the requested model or a fallback model is later than Claude 5.5.